Ravi, who builds software for dental labs, finishes his agent review and sees no list of cleanup checks. His colleague Elena, who had pasted her API key into the chat, got a warning. Ravi wonders whether his checks ran at all.

That difference is by design. The `wrap-up` skill in anthropics/launch-your-agent tells Claude to keep its hygiene sweep, the cleanup pass over a Claude Managed Agent build, quiet by default and to fix silently what it can. Claude mentions an item only when it is materially relevant: the founder must act, or it changes how they use the agent. The skill rules out "✅ all good" lists.

It gives two examples of items that need the founder. An API key that touched chat should be rotated, as in Elena's case. A literal date that Claude cannot patch without the founder's say-so also gets raised.